**How many rounds of testing does a skill need before it's any good? I don't have days for this.**

One round already pays off. With an Agent Skill, a single pass of execute-then-revise improves quality noticeably. A pass means running the skill against real tasks, looking at the results, and rewriting the instructions based on what you saw. If your time is tight, do at least that one cycle, because first drafts usually need refinement. Skills for complex domains often benefit from several passes, so plan to repeat the loop when the subject is complex.